A model listed in `fallbacks` isn't certain to be tried on every Claude Messages API request. One reason is the use of a thread: there, the API might pass over a fallback model. Developers who never chose threads should check how their requests are sent, because a thread is the default for the SDK's beta tool runner. The behavior is the message threads consideration of server-side fallback, the beta feature for retrying refusals on another model.